Server-side fallback trades model choice for a single request: after a Claude API refusal (a safety classifier's decline), the API retries inside the original request, but only permitted models can be named. Client-side fallback, configured as one setting on the SDK client, has a different cost, since every retry it makes is another request. Both approaches are in beta.